Moving a Claude computer use integration to Amazon Bedrock's InvokeModel API (`bedrock-runtime`) changes where the beta opt-in travels. The beta tool version `computer_20251124` is ordinarily enabled with a header:

```
anthropic-beta: computer-use-2025-11-24
```

InvokeModel takes the same string inside the JSON request body rather than as a header. It goes in as an element of the array named `anthropic_beta`:

```json
"anthropic_beta": ["computer-use-2025-11-24"]
```